**Comparing the four severity levels in `ip-clause-review`**

Each clause finding from the `ip-clause-review` skill, in the `ip-legal` plugin of Anthropic's claude-for-legal repository, carries one of four risk levels. The levels differ in how hard the lawyer is advised to negotiate.

| Level | Negotiating stance | Examples the skill gives |
|---|---|---|
| 🔴 Critical | Don't sign without fixing | Assignment gap in a document that should have one; unlimited license where a narrow one was intended; exclusive grant where non-exclusive was intended |
| 🟠 High | Push strongly, and escalate if the other side won't move | Ambiguous scope; missing moral rights waiver in a moral rights jurisdiction; missing further assurances; narrow indemnity |
| 🟡 Medium | Push in the first round, and accept if it's the last open item | Cosmetic but imprecise language; survival periods shorter than standard |
| 🟢 Low | Note it, and don't spend capital | A stylistic deviation that doesn't change the IP allocation |

One further issue has its rating set in advance. When AI-assisted creation is foreseeable (consulting, development, content creation, design) and the agreement has no AI-use disclosure obligation, no representation about AI's role in the deliverables, and no mechanism for separating AI-assisted from human-authored portions, the skill rates it 🟠 High. It recommends adding an AI-use representation and a disclosure obligation, and tags the finding for verification against current Copyright Office guidance and case law.

The rating is one field in a larger block. Alongside it Claude gives a plain-English summary of the clause, what's market for that agreement type, side and jurisdiction, why the clause matters, a proposed redline if one is needed, and a decision call. Where it is uncertain whether the clause achieves the intended IP allocation, the skill has Claude flag it for attorney review and set out the factors cutting both ways instead of deciding silently.